**Incident review: a tutoring app whose Claude API prompt cache was almost never read**

*Background.* In this illustrative case, a Python tutoring service sends a long, fixed set of teaching instructions to the Claude API with a `cache_control` breakpoint on the system text block. Prompt caching matches the exact bytes of the prompt up to the breakpoint (the prefix), so requests share an entry only when those bytes are identical. No request failed, yet input costs stayed high. Three causes turned up.

*Cause 1: a clock in the system prompt.*

```python
system = f"Lesson started {time.time()}\n" + TEACHING_RULES
```

The value of `time.time()` differs on every call, so the prefix did too. `datetime.now()` and JavaScript's `Date.now()` do the same damage, as do `uuid4()`, `crypto.randomUUID()` and request IDs placed early in the content: each request becomes unique.

*Cause 2: personalization in the system prompt.*

```python
system += f"\nStudent: {student_id}"
if exam_mode:
    system += EXAM_RULES
```

The interpolated ID gave every student a private prefix, which ruled out sharing between students. The conditional section added a further split, since each combination of such flags is a distinct prefix.

*Cause 3: two workspaces.* With the prompt corrected, the hit rate was still lower than planned. The web and mobile backends ran in separate workspaces, and the Claude API isolates caches per workspace. Claude Platform on AWS and Microsoft Foundry isolate the same way, while Amazon Bedrock and Google Cloud isolate per organization. No platform shares a cache across organizations. Each backend was writing and reading its own entry for the same prompt.

*Actions.* The team deleted the timestamp, which nothing depended on, and moved the student ID and exam rules after the last breakpoint. Its runbook now says to check for traffic split across workspaces before blaming a low hit rate on the prompt.